`user.message` events carry your intent under the `auto` permission policy of Claude Managed Agents (beta), the policy where the server evaluates each tool call before it runs. What you post in these events can lead the server to allow a call that it would have denied otherwise. There is a limit to this influence: some calls are evaluated as high-risk no matter who asks for them.